An engineer who maintains one of the SDKs for the Model Context Protocol (MCP) thinks the project's voting rules should change. She drafts new wording and plans to put it to a vote herself.

What she has in mind is an amendment to MCP's governance structure, and she cannot propose one. That right belongs only to the Lead Maintainers, the people who hold final decision authority in the project. An amendment put forward by a Lead Maintainer takes effect when two-thirds of all Core Maintainers approve it. Core Maintainers are the group that steers the MCP specification and overall direction, and the threshold is measured against the whole group.

One more approval is required. MCP is established as Model Context Protocol a Series of LF Projects, LLC, so an amendment that passes the vote must also be approved by LF Projects, LLC.